`thinking-binding-controls-2026-08-01` is the `anthropic-beta` header value that goes with `block_binding` on Claude Opus 5.6. Sent on every remaining request of an edited conversation, together with the setting below, it has the API drop thinking blocks that fail the prefix check (the test that `system`, `tools`, and earlier messages are unchanged). `block_binding` sits beside any `display` setting.

```json
{
  "thinking": {
    "type": "adaptive",
    "block_binding": { "prefix_mismatch_behavior": "drop_block" }
  }
}
```

The request succeeds but lacks the reasoning from those blocks. Because dropped blocks can raise output tokens, `"drop_block"` is a stopgap.